Raising a member's spend limit and closing that member's open request for more usage can be a single step in Claude Enterprise. Setting the limit directly with `POST /v1/organizations/spend_limits` does not transition a pending request. The Spend Limits API call that writes the requester's per-user limit at the given `amount` and also marks the request `approved` is `POST /v1/organizations/spend_limit_increase_requests/{id}/approve`. It modifies data, so the Enterprise Admin API key must include the `write:spend_limits` scope.